**A cloud environment with limited networking, from Ruby**

A developer may want a Claude Managed Agents cloud environment that has limited networking while still allowing package managers and MCP servers. In the Ruby SDK those choices are written as a `networking` hash inside `config`, beside `type: "cloud"`. The object that comes back exposes an `env_...` identifier as `environment.id`. The method that accepts this configuration is `client.beta.environments.create`.

```ruby
environment = client.beta.environments.create(
  name: "my-dev-env",
  config: {
    type: "cloud",
    networking: {type: "limited", allow_package_managers: true, allow_mcp_servers: true}
  }
)
```